An operations manager at a logistics firm wonders whether using AI agents means designing new processes from scratch. His team already tracks everything in Jira and writes things up in Confluence.

Atlassian's view, reported in Anthropic's case study on the company, begins from the fact that the workflows already exist. Sherif Mansour, Head of AI at Atlassian, said, "Our customers run billions, with a B, of workflows in Jira and Confluence." The case study places the opportunity inside those existing workflows, in finding the particular steps where an AI agent can deflect a ticket, surface a lead, or cut the time a task takes. Read that way, the manager's job is to go through the processes his team runs today and pick out the steps of those three kinds.